**Q: New here. Beyond the valuation models, can the financial-analysis plugin in Claude for Financial Services size up a company's competitors? And is there help if I want to write a skill myself?**

It covers both. For competitor work, the financial-analysis plugin in Anthropic's Claude for Financial Services repository includes competitive-analysis, a skill for competitive landscape and market positioning. You trigger it with the slash command `/competitive-analysis`.

For writing your own, the plugin includes skill-creator, a guide for creating new skills. A skill in this repository holds domain expertise, conventions and step-by-step methods that Claude draws on when relevant. Unlike competitive-analysis, skill-creator has no slash command.